**Q: Our shared wrapper attaches the same randomness settings to every Claude call. Surely a newer model like Claude Opus 5.6 just accepts them?**

Don't count on that. Those settings are sampling parameters, the options that affect how the model picks its output tokens, and they are among the settings that can return a 400 error on a request to Claude Opus 5.6. A wrapper that adds them everywhere could therefore cause calls to `claude-opus-5-6` to fail.

The "Request requirements" section of the Claude Opus 5.6 migration guide covers settings of this kind, including forced tool use and prefill as well as sampling parameters. It is at https://platform.claude.com/docs/en/models/opus-5-6/migration-guide#request-requirements. Compare your wrapper's defaults with that guidance before routing traffic to the model.